"How AI works" is the one-lesson part of the Claude Academy course "AI Fluency for pK–12 educators" that builds a working mental model of what today's AI can and can't do reliably. Learners explore hands-on with an interactive next-token simulator to see why those limits matter in teaching practice. The course as a whole aims for learners to recognize the capabilities and limitations of generative AI, including hallucinations and knowledge cutoffs.